A paralegal spends her day with individual files in iManage: contracts that exist in several versions, items handled recently, and the occasional comma-separated data file. Her team is considering connecting Claude, and she wonders which of the available actions deal with single files rather than with larger groupings.

The iManage Work Connector for MCP, listed as iManage Work in the Claude marketplace, provides 14 tools. Its document-related tools include these five:

```
download_document
get_document_profile
get_document_versions
get_recent_documents
get_rows_from_csv_document
```

Their names point to downloading a document, getting its profile, getting its versions, getting recent documents and getting rows from a CSV document. For her question about contract versions, the name to note is `get_document_versions`, and for the data files it is `get_rows_from_csv_document`.